`POST /v1/agents` is the request that opens every Claude Managed Agents flow. It stores an agent, which is a persisted, versioned configuration holding the model, system prompt, tools, MCP servers and skills. The request is made once. From then on, each session (a stateful interaction that produces an event stream) names that agent by ID alongside an environment, as in this Python SDK call:

```python
session = client.beta.sessions.create(
    agent=AGENT_ID,
    environment_id=ENVIRONMENT_ID,
)
```

`AGENT_ID` has to refer to an agent that already exists, because a session cannot be started without one.